**I only trust code that runs. Where's that for the Anthropic PHP SDK?**

*Long-time PHP developer, new to Claude. I suspect the runnable samples exist only for Python and TypeScript, and the rest of us get prose.*

PHP is covered. Every Anthropic SDK repository on GitHub ships runnable programs in an `examples/` directory: Python, TypeScript, Java, Go, Ruby, C#, PHP and Rust. Yours is at `https://github.com/anthropics/anthropic-sdk-php`.

Treat those programs as the reference for exact syntax in your language, and prefer them over translating an example written for a different SDK. One difference between repositories is worth knowing: the refusal-fallback / `fallbacks` examples appear in all of them except Rust, so PHP has those as well.